# Troubleshooting: missing rows in the per-user usage report

These symptoms concern `GET /v1/organizations/analytics/user_usage_report`, the Claude API's legacy per-user token report for Claude Enterprise organizations (scope `read:analytics`).

**Totals are lower than the organization's overall usage.** Only usage attributed to a user account is reported. Code Review is excluded, as is Claude Tag (Claude in Slack) usage in Slack channels. Compare against `GET /v1/organizations/analytics/usage_report` with `group_by[]=product`, which covers all usage.

**A member's Claude Tag direct messages are absent.** One-to-one messages are listed under product `claude-tag` only after that member has connected a Claude account.

**`claude_tag_user_ids[]` returns nothing.** Check the ID type. The filter expects Slack user IDs such as `U0123ABCDEF`, and claude.ai user IDs will not work. It also never matches usage outside Claude Tag, or Claude Tag usage that is not attributed to one single user.

**`claude_tag_categories[]` removed all other products.** That is expected. The filter keeps Claude Tag usage in the chosen spend categories (`dm`, `engaged`, `monitoring`, `proactive`, `scheduled`), and usage without a category cannot match.

**A current group member is missing under `rbac_group_ids[]`.** RBAC (role-based access control) group matching looks at membership on the UTC day the usage happened. Someone who joined a group later does not match for earlier days, and usage with no group attribution never matches. Both tagged IDs (`rbac_group_...`) and bare group UUIDs are accepted.

**Pages are shorter than `limit`.** If `exclude_deleted_users=true` is set (it defaults to false), rows with `deleted: true` are dropped and a page may come back short. Continue while `has_more` is true, using `next_page`.